"No changes recommended" is a legitimate final entry in a Claude API preserved-thinking migration report. It applies when the measured slice of conversations replayed thinking on most turns and nothing was dropped, on a model such as Claude Fable 5.2, and it counts as success. In other cases the last section, "Next step / approvals needed", requests whatever is still open, for example a measurement budget or an eval prerequisite. The section just before it records where the production setting, the CI replay and the alert were set.